Anthropic's support team has to be contacted for Claude account deletion in some scenarios. A user can tell whether this applies by checking their account settings, where the requirement is noted. If several accounts are associated with the same email address, the user also has to specify which accounts to delete when getting in touch. Deleting a Claude account is permanent.